An IT administrator at a logistics company is writing her monthly note on what changed in the tools that staff use. A colleague mentioned that the company's own system can now turn away an upload to Claude, and she wants the feature's name, its date and its status.

The feature is file checks, an addition to Inference hooks in Claude. Anthropic announced it on December 4, 2026, as a beta for Claude Enterprise. File checks let an organization's endpoint, the organization's own service that makes the allow-or-deny decision, deny covered file uploads in claude.ai. The timing matters for her note: the denial comes before Claude stores the file. Covered uploads are files uploaded in chats and classic projects. She records the December 4, 2026 date, marks the feature as beta, and adds that it is off by default.